# How to point a Python service at the default workspace with an organization-scoped Claude key

An organization-scoped Developer API key needs a workspace ID on each Claude API request. These steps find the default workspace's ID and configure a Python SDK client with it.

1. **Look up the ID.** The Workspaces page in the Claude Console (`platform.claude.com/settings/workspaces`) has an **ID** column, and the default workspace is among its rows. List Workspaces in the Admin API also returns workspaces, but the default one is omitted unless the request passes `include_default=true`.

2. **Supply the key.** Set `ANTHROPIC_API_KEY`, which the SDK reads, or load the key from your secrets manager and pass it in:

   ```python
   client = Anthropic(api_key=key_from_your_secrets_manager)
   ```

3. **Set the workspace once.** A client built with `default_headers` sends `anthropic-workspace-id` on all of its requests. This one takes its key from the environment variable. Replace the example ID with the one from step 1:

   ```python
   workspace_client = Anthropic(
       default_headers={"anthropic-workspace-id": "wrkspc_01AbCdEfGhJkLmNpQrStUvWx"},
   )
   ```

4. **Send a request and check for a 404.** A `not_found_error` with the message "Workspace `<uuid>` not found." says that the key can't reach the workspace in the header. Confirm that the workspace exists and that the person or service account owning the key has access to it. Also confirm that the service loaded the key you intended, since a key that works only in another workspace returns the same error. The workspace appears in that message as a UUID, not as its `wrkspc_` ID.